**Choosing a branching style by directory in anthropic-sdk-ruby**

Which branching style a contributor writes in anthropic-sdk-ruby depends on where the file lives. In the typed examples, the convention is `case … when`. For code under `test/` or `lib/`, neither of which Sorbet reads, the repository's CLAUDE.md names a different default and calls it the house idiom: Ruby pattern matching.